**How to find a past Claude API invoice or receipt**

You can retrieve a Claude API invoice from email, from the Console, or through Anthropic's Support team.

**Search the billing inbox**

Anthropic emails the invoice automatically after each charge. It goes to your organization's registered billing email address, so that is the mailbox to open. Search it for this subject line:

"Your receipt from Anthropic"

**Download from the Console**

Invoices in the Console are available to users who hold the Admin or Billing role.

1. Log in to the Console with an Admin or Billing role.
2. Find the Invoice history section.
3. Choose one of two options on the invoice you need. "Download" saves the invoice directly. "View" opens it in a new Stripe tab, where you can download it as well.

While scanning the list, remember that not every entry represents money your organization paid. Credit grants that have expired are listed in Invoice history too, and they aren't charges.

**Ask Support for older documents**

If you need an older receipt or invoice and it isn't available in the Console, contact Anthropic's Support team for help accessing it.

If your own Console role is neither Admin nor Billing, a colleague who has one of those roles can download the invoice for you, or someone with access to the billing mailbox can forward the emailed copy.